Two `stop_reason` values, `"refusal"` and `"schema_enforcement_failed"`, mean the next request on a Claude message thread should be a create request and not a continue request. Message threads (beta, header `message-threads-2026-08-12`) store a Messages API conversation on the server. After `"refusal"`, the new thread omits or rewords the turn that led to the refusal. After `"schema_enforcement_failed"`, which concerns loops using a schema or strict tools and means the output never matched its schema, the new thread omits the failed response itself.